Samuel tested a multi-agent check on ten items and liked the result. Before pointing it at five hundred, the startup's engineering lead wants to know what drives the bill.

With Claude Code dynamic workflows, where Claude writes a script that spawns subagents, cost is mostly set in the prompt. Samuel should be explicit about structure, because the harness he describes is the harness he gets. That includes how much verification runs and which stages could use a cheaper model, such as mechanical extraction. He should also watch the per-run cost, which the Python Agent SDK reports on the result message as `total_cost_usd`. Workflows that verify everything cost more than workflows that verify nothing. The same structure scales to hundreds of items without trouble for the script, so his token budget is the constraint on a larger run.